**A rising bill and a release due Friday**

The only developer at a small online tutoring business has several chores piling up. He has lost track of what is running in the company's Azure environment, the monthly bill keeps growing, something in the infrastructure is misbehaving, and a deployment needs checking before Friday. He would like Claude to help with the work itself.

The Azure plugin in the Claude plugin marketplace is described as covering each of these jobs. According to its listing, the plugin enables Claude to perform real-world tasks across 50+ Azure services, and it names four:

- listing resources
- validating deployments
- diagnosing infrastructure issues
- optimizing costs

His inventory question matches the first task, the Friday check the second, the fault the third and the bill the fourth. The listing says that the plugin integrates the Azure MCP server and specialized Azure skills, and it appears at https://claude.com/marketplace/plugins/azure.